**Troubleshooting: Claude's countdown starts over after my code summarizes the conversation**

*Setup.* A Python agent calls the Claude API with `claude-opus-5-6` and a task budget (beta, `betas=["task-budgets-2026-03-13"]`), the advisory token allowance that Claude paces itself against during an agentic loop. When the history gets long, the agent's own code replaces older messages with a short summary.

*Symptom.* Across the whole task, the agent spends much more than the configured `total`, and the overshoot appears in runs where the summarizer ran.

*Cause.* The server keeps no record of the budget spent before a client-side compaction or rewrite. The optional `remaining` field defaults to `total` when omitted, so a request sent after the rewrite without it puts the countdown back at `total`.

*Fix.* Measure the token usage of every message removed from the history so far, subtract it from `total`, and send the result:

```python
tokens_spent_so_far = 45000  # usage of the removed messages

output_config = {
    "task_budget": {
        "type": "tokens",
        "total": 128000,
        "remaining": 128000 - tokens_spent_so_far,
    },
}
```

Here `remaining` comes to 83,000.

*Check before shipping.* The figure must cover removed messages only. The summary you inserted is still in the messages you send, as are any recent exchanges you kept, and the server counts those tokens itself. Adding them to `tokens_spent_so_far` would deduct them twice.

*If the symptom is something else.* Server-side compaction during a turn does not reset the budget, so this cause applies only to history rewritten by your code. A small overshoot can also be normal: the budget is a soft hint, and `max_tokens` is the enforced per-request limit on output.